F32.A is the ICD-10-CM diagnosis code for "depression, unspecified." According to the icd10-cm-skill in the anthropics/healthcare repository, it has held that role since 2022, and F32.9 is not the code to use for that wording. The skill, which has Claude extract billable diagnosis codes from clinical notes, cites this change as its example of how memory of a common code can go stale. It uses the case to justify checking every diagnosis against the ICD-10 Codes connector.